A developer has just shipped hand-written retry code for a car-maintenance assistant that caches a long service manual. When `claude-opus-5-5` refuses, the code resends the request to `claude-opus-4-8` with the token from the refusal. Answers come back, but she wants proof that the second call got the cheaper rate.

The proof is in the retry's own response. Fallback credit, a beta feature of the Claude Messages API (`fallback-credit-2026-07-01` on both requests), reports its result in `usage.fallback_credit`. A status of `redeemed` means that the credited tokens have left `cache_creation_input_tokens` and now appear in `cache_read_input_tokens`:

```json
{
  "usage": {
    "input_tokens": 32,
    "cache_creation_input_tokens": 0,
    "cache_read_input_tokens": 100000,
    "output_tokens": 264,
    "fallback_credit": { "status": { "type": "redeemed" } }
  }
}
```

Here, 100,000 tokens were billed as cache reads and none as cache writes. She should read the field on the retry, the request that carried `fallback_credit_token`.